**Batching tool approvals gives me a 400 on self-hosted Claude Managed Agents**

*To save round trips, my client sends two tool approvals and a follow-up message in one request. Our self-hosted server rejects it. What's the rule?*

On a self-hosted Claude Managed Agents server, each tool confirmation needs a request of its own. The server returns a `400` error when a `user.tool_confirmation` event is sent together with any of these:

- another confirmation
- a message
- a tool result

In your case, send three requests: one for each `user.tool_confirmation` event and one for the message. There is a single exception, which is that sessions with async tools aren't subject to this limit.